Several dated versions of the text editor tool exist, and the one chosen has to match the Claude model being called when the tool is combined with other Claude tools. The text editor tool lets Claude view and edit text files, and its version is given in the `type` field of the tool definition. For instance, `text_editor_20250429` was the release for Claude 4, while `text_editor_20250124` was optimized for Claude Sonnet 3.7.